`Raw error:` is the block of a Claude for Office add-in error paste that holds the SDK or HTTP error, and the claude-for-msft-365-install plugin's `debug` command treats it as the ground truth. Among the patterns it lists, `invalid_client` (a 401 from Google) means the `google_client_secret` is wrong for that `google_client_id`, which can be verified in GCP Console → Credentials. `Load failed (<host>)` means the network is blocked at the WebView layer, and the firewall needs to allow that host.